**How granular is cache diagnostics? What kinds of changes can it point to?**

Cache diagnostics, the Claude API feature that compares a request with the one before it to explain prompt cache misses, places a divergence in one of four areas:

- the model
- the system prompt
- the tools
- the message history

If your tool definitions came out in a different order on the second call, for instance, the relevant area is the tools, while a rewritten earlier turn falls under message history. The result describes the first point where the two requests differ. For the comparison to run, both requests must include the `diagnostics` object, and the second must name the first response's `id` as `previous_message_id`.